With a project-wide find-and-replace open, a developer at a crossword publisher is about to rename every `group_type` and `workspace_id` in his organization tooling. He has heard that both names disappeared from the Admin API in API version `2026-10-21`.

Only the response side changed. On that version, rate limit responses carry `group.type` instead of `group_type`, and API key responses carry `scope` instead of `workspace_id`. Two request inputs stay exactly as they were: the `group_type` query parameter and the `workspace_id` filter on the API key list.

So a Python SDK call that filters rate limits keeps its argument name:

```python
client.beta.organization.rate_limits.list(group_type=group_type)
```

He should edit only the lines that parse results. For API keys, those lines need more than a rename, since `scope.workspace_id` gives the real workspace ID even for the Default Workspace, and an all-workspaces key has `scope: {"type": "organization"}`.